**Prospector fallback in Common Room's account-research skill**

The `account-research` skill in the Common Room plugin tells Claude not to stop when a company has no match in the user's workspace. Claude instead looks the company up in Prospector, which holds only companies that are not in the workspace, and it does so by domain. If the user supplied only a company name, Claude asks for the domain first.